During code review for a podcast-editing app, a new hire spots `betas=["mcp-client-2025-11-20"]` in a Python SDK call to `client.beta.messages.create`. The call lets Claude use tools on the company's private episode-catalog server. The string looks like a leftover date, and he proposes deleting it.

It should stay. The value is a beta header, and on Claude Platform beta headers give access to experimental features and new model capabilities before they become part of the standard API. They are how a request opts in to something that has not yet joined that standard surface.

Here the app relies on MCP tunnels, a research preview that connects a workspace to private Model Context Protocol (MCP) servers. Using tunnels from the Messages API requires an `mcp-client-*` header. He could swap the value for `mcp-client-2026-09-15` or `mcp-client-2026-11-21`, but one of the three must be present.